**We show the reply to the user as soon as the Claude API returns. With server tools on, is any returned response final?**

No. Check `stop_reason` first. Server tools like `web_search` and `code_execution` run in a loop on Anthropic's side, and that loop has an iteration cap. If Claude is still iterating when it hits the cap, the API returns `stop_reason: "pause_turn"` in place of `"end_turn"`.

A paused turn is incomplete work, so displaying it as the answer would give your user something Claude hadn't finished. Treat `"pause_turn"` as a signal to continue: send the conversation again with the paused response included, and Claude carries on from where it stopped. Present the result once the turn actually ends.